A meal-planning assistant's developer notices odd caching on turn six of a chat and tries to compare that request with turn five. The client had sent the `cache-diagnosis-2026-04-07` header all along, yet the Claude API reports `previous_message_not_found`.

The cause is a September 9, 2026 change to cache diagnostics. The API began storing a request's fingerprint, the record that a later turn refers to through `previous_message_id`, only when the request includes the `diagnostics` object. A request with the header alone was still accepted, but no fingerprint was saved. Turn five left nothing to point at.

The working pattern is to include `diagnostics` on every turn, starting the conversation with:

```json
"diagnostics": {"previous_message_id": null}
```

Later turns point `previous_message_id` at the earlier message. The header itself stopped being required on September 23, 2026, when the feature left beta.